Sometimes the Claude Managed Agents server cannot decide on a tool call under the `auto` permission policy, and it holds the call for you to approve. The tool-use event then has a top-level outcome of `"ask"`, with a nested outcome that matches it:

```json
"evaluated_permission": "ask",
"evaluation": {
  "type": "auto",
  "evaluated_permission": { "type": "ask", "reason_code": "indeterminate" }
}
```

The reason code for this missing determination is `indeterminate`. Answer the pause by sending `user.tool_confirmation`.